`.mcp.json` is where the Claude for Financial Advisors plugin declares its connectors, the links through which Claude draws data from third-party systems an advisor's firm uses. Each connector is declared there once and described in README.md. The plugin's contributing guide attaches a condition to new entries: add a connector only when a skill actually reads from it.